The `config` object passed to `client.beta.environments.create` defines a Claude Managed Agents (beta) environment, the reusable template from which session containers are started. In the TypeScript SDK call below, `config` holds two things: `type: "cloud"` for Anthropic's infrastructure and a nested `networking` block, which does not go at the top level next to `name`.

```ts
const env = await client.beta.environments.create({
  name: "my_env",
  config: {
    type: "cloud",
    networking: { type: "limited", allow_package_managers: true, allow_mcp_servers: true },
  },
});
```

The `limited` policy denies egress by default. The two flags open package registries such as PyPI and npm and the agent's configured MCP server endpoints.